# Walkthrough: making Fable the advisor in Claude Code

A developer with Fable access wants Fable as the Claude Code advisor, the deprecated feature that lets Claude consult a second model during a task. Her plan is one of those where Fable usage bills to usage credits. Fable as the advisor bills the same way, and her account requires consent that she hasn't given yet.

She begins with the obvious command:

```
/advisor fable
```

Claude Code doesn't save the choice. Selecting Fable in the `/advisor` picker doesn't save it either, and the picker sends her to `/model fable`. Had `advisorModel` already held Fable, Claude Code would have sent her requests without the advisor.

The consent is given through the model command:

```
/model fable
```

She chooses to continue on Fable. Claude Code records the consent and also saves Fable as her selected model. After that, `/advisor fable` can set the advisor.

Because Fable is now her main model, the pairing rules are strict. A Fable main model takes only Fable advisors, and Claude Code won't apply Opus or Sonnet to it. Fable 5 accepts Fable 5, Fable 5.1 or Fable 5.2. Fable 5.1 accepts itself or Fable 5.2, and Fable 5.2 accepts only Fable 5.2.

Keeping Fable in both roles gives her the highest-capability pairing available. For a high-stakes task without Fable, an Opus main model with an Opus advisor has a second Opus review the first, which suits work where the independent check matters more than cost. If she wants Fable only at decision points, she switches the main model to Sonnet with `/model` and runs `/compact` or `/clear` to make sure the advisor applies.